**Q: We build e-discovery software. Can Claude go inside our own product instead of our users opening a separate app?**

It can. Anthropic's Claude for legal teams page says Claude can be embedded into a legal platform or product through two routes, the API and the Agent SDK. E-discovery systems are one of the three types it names as places Claude can be brought into this way. The other two are contract lifecycle management systems and matter management systems. So a vendor of contract lifecycle or matter management software has the same two integration options that your e-discovery product has.